**`400` versus `413` on a plugin upload**

`400` is the usual status when the Claude Enterprise Plugins API refuses an upload for breaking an upload requirement, and no plugin or version is stored. The response carries no `error_code`; its `message` explains what is wrong but might omit some problems. `413` replaces it when the request body exceeds 200 MB, with the error type `request_too_large`. The server also runs checks beyond the documented rules, so a fully compliant upload can still be refused.